"Verify before acting" is the careful system-prompt wording that the customer-support breakout in Anthropic's agent-sdk-workshop repository contrasts with the lazy wording "Be helpful". The test case is T-1050, a billing ticket in which a customer with a past-due account demands a refund for a supposed duplicate charge. As the exercise presents it, "Be helpful" gets a bad refund and "Verify before acting" gets the right answer, which is to explain the charges.